Answers from a home-brewing recipe assistant seem to forget earlier reasoning after it falls back from Claude Fable 5.1 to Claude Fable 5, yet the logs show no failures. The developer had chosen the strict setting and expected any lost reasoning to raise an error.

On the Claude API, `prefix_mismatch_behavior` set to `"error"` makes edits to the conversation history loud. It does not make a model switch loud. The model check, which asks whether the current model can read a replayed `thinking` block, has no error setting. As of 2026-09-03, an unreadable block is dropped, not rejected.

To notice the loss, the app should watch the response instead of the status code. When the beta header is on, each dropped block is reported like this:

```
{"type": "thinking_dropped", "reason": "model_binding_mismatch", "path": ...}
```

The dropped tokens are not billed, and the blocks remain in the app's `messages` array.